**Q: TRES feedback skill: does it only run when asked?**

No, `tres-request-skill-update` in the TRES Finance plugin for Claude Code has two modes. The first is explicit feedback: the user asks to submit feedback or report a bug, and the full guided flow begins at Step 1, which identifies the submitter. The second is an end-of-conversation prompt, triggered proactively when the user signals that the task is complete, for example with "thanks", "that's all" or "looks good". In that mode the skill calls for a quick, non-intrusive nudge rather than the whole flow, and the full guided flow runs only if the user opts in.